**How to trim latency and token use after a Claude Opus 4.8 system prompt has grown**

Suppose an internal help desk bot on the Claude API has adaptive thinking enabled through `thinking: {type: "adaptive"}`, and its system prompt has expanded to cover dozens of procedures. Replies feel slow and long. Three things can be adjusted.

**Step 1: Steer how often it thinks.** With a large or complex system prompt, Claude Opus 4.8 can think more often than you would like. The triggering of adaptive thinking responds to guidance such as this:

```text
Thinking adds latency and should only be used when it will meaningfully improve answer quality — typically for problems that require multistep reasoning. When in doubt, respond directly.
```

Measure what the change does to performance before you keep it.

**Step 2: Shorten the visible answer.** To reduce verbosity, add:

```text
Provide concise, focused responses. Skip non-essential context, and keep examples minimal.
```

Read some transcripts for recurring patterns. If the bot over-explains, write an additional instruction for that. A sample reply at the right level of concision tends to work better with Claude Opus 4.8 than a bad sample or a list of prohibitions.

**Step 3: Revisit effort.** The effort parameter tunes intelligence against token spend, so lowering it buys faster speed and lower cost at the price of capability. Keep the recommended starting points in view: `xhigh` for coding and agentic use cases, and a minimum of `high` for most intelligence-sensitive ones. Experiment with other levels to tune token usage and intelligence for the help desk's own questions.